**A limit of 10000000 enforced by script**

A size greater than 10000000 triggers a denial with the reason "File too large" and `exit 2` in one Claude Code plugin hook example. Comparing a number with a limit is purely deterministic, so the example uses a script and no LLM prompt. The size comes from trying one form of `stat` and falling back to another:

```bash
size=$(stat -f%z "$file_path" 2>/dev/null || stat -c%s "$file_path" 2>/dev/null)
```

The plugin-dev hook migration guide gives this as its example of a deterministic check suited to a command hook.